**Q: I'm scripting a rollout that starts the moment a new CA appears on our MCP tunnel in Claude Enterprise. Is it usable instantly, or do I need a pause?**

Build in a pause of 1 minute. A newly added certificate authority (CA) can take time to apply, so wait that long before you deploy a server certificate that it issued. The delay matters because requests fail unless the issuing CA is active on the tunnel.

The wait is the last step of adding a CA. Before it, you print the SHA-256 fingerprint of `ca.crt`, an Owner adds the file on the tunnel's page in claude.ai, and the two of you confirm that the fingerprints match. When the minute is up, carry on with the deployment.